`User-Agent: YourApp/1.0.0 (https://yourapp.com)` is the sample header that Anthropic gives for integrations calling the Usage and Cost API, Claude Platform's legacy API for usage and cost reports in Claude Console organizations. Setting it helps Anthropic understand usage patterns. The sample value holds an application name, a version and a URL in parentheses:

```text
User-Agent: YourApp/1.0.0 (https://yourapp.com)
```

Developers building an integration on this API should send such a header. New integrations are directed to the Usage and Cost Analytics API, which is in beta.